`account_type` is a field on two activities in Anthropic's Compliance API feed (`GET /v1/compliance/activities`): `verification_portal_account_linked` and `verification_portal_account_unlinked`. It states what kind of account was linked to, or unlinked from, the organization in the Verification Portal. Four values exist: `"aws_account"`, `"google_cloud_project"`, `"unspecified"` and `"user_profile"`. The list is not final, because values may be added over time.